**Building and managing JupiterOne dashboards through Claude**

Dashboard work in JupiterOne can be requested from Claude in natural language, and five tools stand behind it. The two creation tools are `create-dashboard` and `create-dashboard-widget`. One tool, `update-dashboard`, is named for updating. The two retrieval tools are `get-dashboards` and `get-dashboard-details`. These five are part of the JupiterOne connector that the Claude marketplace lists.